Which part of a Claude Messages API request holds the pointer to a file that was uploaded earlier? It goes in a content block, and three block types accept it. PDFs and plain text use `document`, pictures use `image`, and files sent to the code execution tool use `container_upload`. The pointer itself is the `file_id` that the Files API returned at upload time. One condition applies to all three blocks: the model named in the request has to support that file type.